Fetching content or metadata for entries in a chat message's `generated_files` array does not require sorting them by prefix. One family of Claude Compliance API endpoints takes both `claude_file_...` and `claude_gen_file_...` IDs from that array. It rejects a path ID of the wrong form with status 400, type `invalid_request_error` and a message beginning `Invalid claude_gen_file_id format`. Those are the generated-file endpoints under `/v1/compliance/apps/chats/generated-files/*`.